**Can Access Transparency be toggled off later? And it's been an hour with zero entries. Is it broken?**

It can't be turned off. When Enterprise Frontier Safeguards (EFS) is turned on for a Claude Platform workspace, Access Transparency turns on with it, permanently for that workspace. Its job is to record when Anthropic personnel access covered data.

An empty record after one hour doesn't point to a fault. Access Transparency might record nothing for up to 2 hours after it turns on, and you're still inside that window. For the same reason, don't read the absence of entries during those first 2 hours as proof that no access happened.